**Effects of turning off "Allow access to the MCP connector"**

With **Allow access to the MCP connector** off for an organization, Claude's beta connector to remote Model Context Protocol (MCP) servers stops working in three places:

- Messages API: a request containing `mcp_servers` fails with error code `organization_mcp_servers_disabled`.
- Message batches: every request containing `mcp_servers` receives an `errored` result.
- Claude Managed Agents: sessions lose the ability to use MCP servers.

An organization admin controls the setting from the Claude Console's Capabilities page.